**Why Google Cloud may answer 403 for Claude Opus 5.6**

On Claude Models on Google Cloud (Google managed), a Claude Opus 5.6 request can keep returning 403 until you turn on data sharing, while the equivalent failure on the Claude API is a 400. Both errors mean the request misses the model's 30-day data retention requirement. That requirement is new relative to Claude Opus 5.5 and is waived only for organizations eligible to use Claude Opus 5.6 with zero data retention (ZDR). If you rely on Legacy ZDR or reach Claude through a cloud platform, confirm ahead of migration whether you have to enable retention.